Triathlon coaches request twelve-week training plans from a C# desktop app, and long plans arrive as JSON that breaks off around week nine.

The app gets that JSON through structured outputs on the Claude API, with `claude-opus-5-6` following a schema. A reply truncated this way carries `stop_reason: "max_tokens"`, and the remedy is to send the request again with a higher limit. The C# SDK names the setting `MaxTokens`, as does Go. Java and PHP use `maxTokens`, and elsewhere it is `max_tokens`.

For sizing, leave room for about twice the output expected, thinking included. Thinking tokens draw on the same limit, and thinking is on by default for many models. If a full plan plus thinking takes roughly 4,000 tokens, a limit near 8,000 fits that rule. The truncated reply might not match the schema, so the app shouldn't parse it.